A developer builds a visit-note summarizer for medical clinics, and the notes contain patients' health details. Her company has a Business Associate Agreement (BAA) with Anthropic. She plans to route clinic requests through the workspace where Enterprise Frontier Safeguards (EFS) is on, reasoning that the data belongs to the clinics and the agreement covers it anyway.

On Claude Platform, that routing isn't allowed. EFS isn't a HIPAA-eligible service, and a BAA doesn't extend to it. Protected health information (PHI) must stay out of any workspace that uses EFS, and the rule applies equally when a company sends the PHI on its customers' behalf.

A company whose customer traffic includes PHI should plan to split that traffic off before accepting the EFS terms. An organization that processes PHI doesn't get EFS.